**Allowing presentations without allowing everything else**

A consultancy's operations manager, Ingrid, wants staff to build client presentations and written reports with Claude right away, but would like to hold back animations and data dashboards until she has run a training session. She assumes it is all or nothing. It is not: Anthropic's built-in Artifact types include Slides, Design, Design systems, Claude Docs, Motion and Dashboards, and each one has its own organization setting that lets members create it.

Ingrid can therefore have the Slides and Claude Docs settings on while the Motion and Dashboards settings stay off. When any of these settings changes, the Claude Compliance API records it. `GET /v1/compliance/activities` returns a `ClaudeOrganizationSettingsUpdated` activity whose `updates` array has an entry for that type, for example `artifact_type_slides_enabled` for Slides or `artifact_type_motion_enabled` for Motion.